**Do I have to contact Anthropic to change chat ratings for my team?**

*Question:* I assumed that stopping my team from sending thumbs up / thumbs down on Claude chats meant filing a request with Anthropic support. I'm the Primary Owner on our Team plan. Is that the process?

*Answer:* You can make the change yourself. On Claude Team and Enterprise plans, a Primary Owner or Owner changes this with a toggle on the organization's "Rate chats" setting. That toggle determines whether the members of your organization can submit thumbs up / thumbs down feedback to Anthropic. Since you're the Primary Owner, you already hold a role that can use it, and anyone in your organization with the Owner role can do the same.